**`end_times` and `end_date_time`**

`recurrence.end_times` and `recurrence.end_date_time` are the two fields that the Zoom plugin's Meeting Automation examples use to end a recurring Zoom meeting series. `end_times` is a number of occurrences and appears in the daily example, where it is 90. `end_date_time` is a date and appears in the weekly example. The Zoom plugin is a partner-built Claude plugin, and both examples call the Zoom REST API.

```javascript
// Daily example
recurrence: {
  type: 1,
  repeat_interval: 1,
  end_times: 90
}

// Weekly example
recurrence: {
  type: 2,
  repeat_interval: 1,
  weekly_days: '2,4',
  end_date_time: '2024-12-31T00:00:00Z'
}
```